Two different needs around tool calls were met by two separate Claude API betas in 2025. A developer who wanted tool use parameters to arrive unbuffered, with no JSON validation applied, needed fine-grained tool streaming, enabled from June 11, 2025 by the beta header `fine-grained-tool-streaming-2025-05-14`. A developer who wanted Claude to think after one tool call and before the next needed interleaved thinking, which the beta header `interleaved-thinking-2025-05-14` switched on from its May 22, 2025 launch.